If a map of record locations doesn't carry over to a later chat in Claude Cowork, memory is the setting to check. Claude can build the map with memory off, yet it won't be kept for future conversations. Memory turned on, together with a task that runs in the cloud, is the setup listed for the /where-things-live skill in Claude for Nonprofits. Beyond that, there is nothing to attach: a rough idea of where the team stores each record type is enough to answer Claude's questions.